Before adjusting anything to make a phased, many-agent background run in Claude Managed Agents cost less, finish sooner or produce better output, a developer has one thing to look at. With dynamic workflows the agent, not the developer, is the one who wrote what the run carries out, and it is open to inspection. The step that precedes any change is to read the workflow the agent wrote.